**What scheduled deployments are meant for**

Scheduled deployments in Claude Managed Agents are aimed at recurring work. When Anthropic announced the public beta on June 9, 2026, it gave three examples: a nightly data sync, a weekly compliance scan, and a daily digest. In each case the deployment fires on a cron schedule, and the agent begins a new session to complete the task.